Diego, a backend developer at a travel startup, sends his first request to `POST /v1/organizations/webhooks` and gets `404`. He rereads the path three times looking for a typo and finds none.

For this Claude API operation, which creates an organization webhook endpoint (an HTTPS URL that receives event deliveries), two things other than a mistyped path produce a `404`. The first is a missing beta header: a request without `anthropic-beta: webhooks-2026-10-07` returns `404`, exactly as if the API did not exist. The second is access. Anthropic turns organization webhook endpoints on for each organization, and until Diego's is on, his requests return `404` even with the header.

He should add the header first. If the `404` remains, the feature may not be on for his organization yet. It is not available at all to organizations with HIPAA readiness enabled.